**I have Anthropic's Tokyo developer event down as 10 June 2026. Is that right?**

Yes, that date matches. Anthropic scheduled Code with Claude Tokyo for 10 June 2026, with Tokyo as the host city. The event belongs to Code with Claude, Anthropic's series of developer events, and Anthropic presented it as a day of hands-on workshops, live demos of new capabilities and conversations with the teams behind Claude. Tokyo came third by date among the three livestreamed events Anthropic listed together, following San Francisco on May 6 and London on 19 May.